**Logged in, but as whom?**

Ingrid added a checkpoint page before her school's gradebook tool forwards teachers to an outside storage provider. The page lets through anyone who is logged in. A reviewer points out that a tricked teacher has a valid login too.

The checkpoint is what the 2026-07-28 Model Context Protocol (MCP) specification calls a "connect URL": a page on a web-accessible MCP server that a URL mode elicitation (a request directing the user to an external URL) targets instead of the third-party authorization endpoint. In the specification's non-normative example, it checks two things. The user has a valid session cookie, and that cookie is for the same user who was using the MCP client to generate the elicitation.

Ingrid could implement the second check by comparing the authoritative subject (`sub` claim) from the MCP server's authorization server to the subject from the session cookie, forwarding only on a match.